If some of your Claude Code plugin marketplaces (plugin catalogs) were pre-populated by an operator and others were not, you can still update the ordinary ones together. Catalogs that came through `CLAUDE_CODE_PLUGIN_SEED_DIR` are seed-managed and read-only, so they are passed over while the remaining marketplaces get updated. This skip-and-continue behavior belongs to the bulk `marketplace update`. Don't expect the bulk run to change a seed-managed catalog, since only an update by the seed image's maintainer changes its content.